A regulatory researcher, Anders, consulted fourteen web pages while checking the material in his community skill. Some of the addresses end in long search parameters. He wants to list them so that users can repeat his check, and needs to know the limits.

In the legal-builder-hub plugin from Anthropic's claude-for-legal repository, those addresses go in the `verified_against` field of `SKILL.md` frontmatter. The field must be a list of URLs with at most 10 entries, each no longer than 2,048 characters. Every URL uses `https://` (or `http://`) and has a hostname, with an optional path.

```yaml
verified_against:
  - https://www.ecfr.gov/current/title-16/part-312
```

Query strings and fragments are stripped before display, so users will not see Anders's search parameters. With fourteen pages, he has to cut the list to ten or fewer.